**I saw something called Domain for Anything in the Claude marketplace. What does it actually do?**

Domain for Anything by WeInc is a plugin listed in the Claude marketplace. It lets you take a domain you already own and point it at something you already use, such as a Notion page, a Linktree, a Shopify store, a booking page, a Google Doc or a page made in Claude. You make the request in chat. The result is served over secure https, and the setup takes one DNS change, meaning one record that you add where you bought the domain. The marketplace listing has an "Add to Claude" button.